**Q: The Claude Agent SDK has a hook for blocking prompts, so surely that's always better than an `if` statement in my code?**

Not always. A plain Python function called before you start `ClaudeSDKClient` has two advantages over the `UserPromptSubmit` hook, which fires before the prompt reaches Claude and can block it.

The first is control of the rejection message. Your function returns the text, and you decide how to show it. With the hook, as of March 9, 2026, a block left `ResultMessage.result` empty and the reason never reached the caller.

The second is visibility. A plain check sits in your run function, where anyone reading the flow sees it, whereas a hook is registered on the `ClaudeAgentOptions` object. The hook remains the closest structural match to the OpenAI Agents SDK's `@input_guardrail` if mirroring that design matters to you.